**Q: A forum post claims to have the "leaked" system prompt for Claude Sonnet 5 from claude.ai. Any way to tell if it's genuine?**

Compare it with the official text, which isn't secret. Anthropic publishes the system prompt that Claude Sonnet 5 uses on claude.ai and the Claude apps. You'll find it in the Claude Platform docs, filed under release notes, at https://platform.claude.com/docs/en/release-notes/system-prompts/claude-sonnet-5. Keep the scope in mind when you compare: that page is for Claude Sonnet 5, and the surfaces it names are claude.ai and the Claude apps. If the forum post came from a different model version, such as Claude Sonnet 5.6, the Sonnet 5 page is the wrong one to check it against.